After finishing a migration project, Chidi uninstalls the database plugin he had added to Claude Code. Looking at his plugin list afterward, he still sees two plugins that arrived along with it and that he never chose himself.

Those are auto-installed dependencies. A Claude Code plugin can declare other plugins that it depends on, and installing it from a marketplace installs and enables them as well. Uninstalling doesn't reverse that step: the auto-installed dependencies stay after the plugin is gone.

They remain until Chidi prunes them. He does that from his shell:

```bash
claude plugin prune
```

A full cleanup therefore takes two steps. He uninstalls the plugin, either on the **Installed** tab of `/plugin` or with `claude plugin uninstall`, and then runs `claude plugin prune` for the dependencies left behind.